A strategy for Hyperliquid crypto perpetual futures can begin in Claude either as a description or as a verified strategy taken from a library. From there the user can edit it by describing changes, backtest it, set runs side by side for comparison, keep notes, and share a result through a link. Checking how already-running strategies are doing is also possible. All of these abilities appear in the Claude marketplace listing for the Keel plugin, and the library and running strategies are Keel's.